Release timing and feature coverage separate the two ways of using Claude with AWS. On the partner-operated route, AWS runs the service, release schedules vary, and only part of the feature set is offered; that route is Amazon Bedrock. On the other route, the API matches the first-party one on the same day, apart from per-feature exceptions, because Anthropic is the operator. Developers know this second route as Claude Platform on AWS.